# How to set a workspace rate-limit override with curl on the Claude API

**1. Gather the two path values.** The Set Workspace Rate Limits endpoint needs `workspace_id`, which is the ID of the workspace, and `rate_limit_id`, which is the `id` of the organization's rate-limit entry that you want to override. Put them in `WORKSPACE_ID` and `RATE_LIMIT_ID`.

**2. Send the request.** This call sets the workspace's `fast_itpmca` limiter to 0. The `anthropic-version` header is optional on this endpoint.

```bash
curl https://api.anthropic.com/v1/organizations/workspaces/$WORKSPACE_ID/rate_limits/$RATE_LIMIT_ID \
    -H 'Content-Type: application/json' \
    -H 'anthropic-version: 2026-10-21' \
    -H "Authorization: Bearer $ANTHROPIC_API_KEY" \
    -d '{"limits": [{"type": "fast_itpmca", "value": 0}]}'
```

**3. Read the response.** A successful call returns a `WorkspaceRateLimit` object: the entry for the group you targeted, with your request applied. It has the shape that `GET /v1/organizations/workspaces/{workspace_id}/rate_limits` returns. A 200 response, with placeholder values, looks like this:

```json
{
  "group": {"id": "id", "display_name": "display_name", "type": "model_group"},
  "limits": [
    {"org_limit": 0, "source": {"type": "workspace"}, "type": "type", "value": 0}
  ],
  "models": ["string"],
  "rate_limit_id": "rate_limit_id",
  "type": "workspace_rate_limit",
  "workspace_id": "workspace_id"
}
```

Check that `workspace_id` and `rate_limit_id` match what you intended, then find your limiter in `limits` by its `type` and confirm its `value`. The `group` object carries the group's `id`, `display_name` and `type`.

**4. Allow time for the change.** The response reflects the request right away, but the new limit takes effect within about an hour. Wait that long before you test whether the override is being enforced.